**Q: Known gotchas for the Sentry triage Managed Agents quickstart? Where are they written down?**

They are in `skill.md`, in the `managed-agents/sentry` folder of anthropics/claude-quickstarts, together with the setup checklist and a debugging table. The quickstart's `CLAUDE.md` lists six gotchas that the file covers:

- The vault, which stores the Sentry credential, always sends `Authorization: Bearer`.
- `allow_mcp_servers` is set against `allowed_hosts`.
- Reauthorizing follows an archive-to-reauthorize pattern.
- A deployment pins an agent version.
- Cron has DST (daylight saving time) semantics to account for.
- Auto-pause has its own entry.

`CLAUDE.md` tells Claude to read `skill.md` and go through its checklist with the user in order when asked to set up or debug the quickstart.